**When the short Claude Code sign-in link doesn't work for you**

On November 20, 2026, version 2.1.330 of Claude Code shortened the claude.ai sign-in link shown by `/login`, `claude auth login` and `claude setup-token`. If opening the short link leads to an error, or if a script needs to read values out of the link, the full-length version can still be printed. That release provided an environment variable for the purpose, `CLAUDE_CODE_FULL_SIGN_IN_LINK`, and the value to give it is `1`:

```bash
export CLAUDE_CODE_FULL_SIGN_IN_LINK=1
```